Catching up on email, checking a calendar before a meeting, or looking something up on the web can all be done by asking Claude aloud. The request draws on web search or on tools the user has already connected, such as Slack, Google Docs, Google Calendar, and Gmail. Free plan users can connect one tool, while paid plans can connect more. This happens in voice mode, the beta spoken-conversation feature of the Claude apps, where some results cannot appear on screen and calling several tools together may cause a brief delay.